A junior analyst at a sportswear agency has just had a market data plugin added to Claude. He does not know how to phrase a request and assumes he must learn a query syntax first.

The Similarweb plugin's listing in the Claude marketplace shows two example prompts, and both are ordinary sentences. The first is "Show me Nike's traffic sources breakdown", and the second is "What keywords is Adidas ranking for?" One is a command and the other is a question, and each names a brand together with the data wanted: traffic sources in the first case, keywords in the second. The listing introduces them with "Ask things like", so they serve as patterns. The analyst can keep the same form and put in the brand that his client cares about.